**Q: Following plugin-dev's Quick Start for my first plugin. I have to add an MCP server and hooks before I'm done, don't I?**

No, both of those steps are marked "if needed". The Quick Start in Anthropic's plugin-dev toolkit for Claude Code plugins has three steps, and you carry out each one by asking a question:

1. **Plan the structure** with the plugin-structure skill, asking "What's the best directory structure for a plugin with commands and MCP integration?"
2. **Add MCP (Model Context Protocol) integration, if needed,** with the mcp-integration skill: "How do I add an MCP server for database access?"
3. **Implement hooks, if needed,** with the hook-development skill: "Create a PreToolUse hook that validates file writes".